"Claude with Amazon Bedrock" is a course offered on Claude Academy. It opens with a course introduction that gives an overview of Claude models. Eight modules follow in this order: Working with the API, Prompt evaluations, Prompt engineering, Tool use, Retrieval Augmented Generation, Features of Claude, Model Context Protocol and Agents. After the Agents module, the course closes with a final assessment.